Check where your Foundry deployment is hosted before adding user profile IDs, the values that attribute requests to end customers, to its traffic. One hosting type requires you to get in touch with your Anthropic account team ahead of sending any ID. That type is a Claude in Microsoft Foundry deployment hosted on Azure, as opposed to one hosted on Anthropic.